**Q: I just installed Claude Code. Do I have to register Anthropic's official plugin catalog by hand before I can install anything from it?**

Normally you don't. Claude Code adds the official marketplace, `claude-plugins-official`, for you the first time you start an interactive terminal session. After that, a command such as `/plugin install commit-commands@claude-plugins-official` can draw on it.

Two things can block the automatic step: a managed policy, or the `CLAUDE_CODE_DISABLE_OFFICIAL_MARKETPLACE_AUTOINSTALL` variable. If the official marketplace is missing on your machine, those two are worth checking, along with whether you've started an interactive terminal session yet, since that first session is when Claude Code adds it.